Wondering whether a particular Claude Platform feature works on `bedrock-mantle`? Start from the Features overview and go to that feature's page, where an Availability section gives the answer. Look for the platform name and not the endpoint name: in that Availability section, the `bedrock-mantle` endpoint of Claude in Amazon Bedrock is called "Amazon Bedrock".